The QuickDesign skill in anthropics/claude-plugins-community divides a Seedance 2.0 Reference-to-Video (R2V) prompt between reference images and words. `@Image1`, the first reference image, supplies identity, wardrobe, lighting or mood, and setting, with the setting getting only a "same setting" pin. `@Image2` and `@Image3` carry product details such as stitching, labels or engravings, which are never described in prose. Words are for the action, which is new in each segment, and for dialogue in quoted-speech form. A camera framing change can go in words or in a per-segment edited reference.